**Q: What does the "See what Claude learned about you" button do after an import?**

It starts a new conversation with Claude using this prompt:

```
I updated my memory. What did you learn about me?
```

The button follows a memory import, in which you paste memory exported from another AI provider into Claude on the web or Claude Desktop. In the legacy memory experience, still used by a small number of Team and Enterprise organizations, updated memory appears within 24 hours once the import is complete. Claude's reply may not include everything you pasted: imports are experimental, and personal details unrelated to work may not be retained.